Three complaints arrive about one factory-monitoring agent on the Claude API. It loads too many tool schemas at startup, it pays for the same definitions on every request, and its history fills with old sensor readings over a shift. The lead developer assumes that she must choose one remedy.

She can combine them. Tool search, programmatic tool calling, prompt caching and context editing each solve a different part of the context problem on Claude Platform, so they can be used together. For this long-running agent, tool search loads fewer tool definitions by deferring them until Claude asks. Prompt caching amortizes the cost of the definitions that remain. Context editing trims stale `tool_result` blocks as the conversation grows.

Should she later spot chains of small calls that could run as one script, programmatic tool calling can join the other three.